Strict tool use (`strict: true` on a Claude API tool definition) gives two guarantees when a response's stop reason is `tool_use`. First, the `input` field of the `tool_use` block, which holds the arguments for the call, strictly follows the tool's `input_schema`. Second, the tool `name` is always valid, coming from the tools you provided or from server tools. Both guarantees are stated for that stop reason.